**We run one service on an older Claude model and another on Claude 4.6. A teammate says we must strip every assistant message from both. Is he right?**

He's overstating the change. It concerns prefill, meaning a partial assistant message given to Claude to continue, and it has two limits.

The first is the model. Claude 4.6 and later models and Claude Mythos Preview reject a last-turn prefill with a 400 error, while earlier Claude models continue to support prefills. Your older service can stay as it is.

The second is the position. Only the last assistant turn is affected, so assistant messages elsewhere in the conversation are fine on the Claude 4.6 service too.

Model intelligence and instruction following have improved enough that most prefill use cases no longer need it.